**`/cd` loads the new directory's configuration right away**

`/cd` moves a Claude Code session to another directory. Version 2.1.246 (August 25, 2026) improved it so that the destination's project settings, hooks, `.mcp.json` servers, skills and agents took effect immediately after the move. Before that, they applied on `--resume`. The MCP servers defined in `.mcp.json` still went through the usual approval prompt.